**`/champion-kit:maturity`**

`/champion-kit:maturity` is the measuring command in the Champion Kit plugin for Claude Code. It scores an organization on the steps of AI adoption, backs the score with evidence, and writes a polished, shareable HTML report named `ai-maturity-report.html`. According to the Champion Kit README, the plugin never ranks people. The maturity report covers teams, while `/champion-kit:climb` helps one person pick a next step, and that result stays between the person and the champion.